# Errata: Four Corrections to a Team Wiki on Claude Effort and Cost

Suppose a team's planning wiki summarizes Anthropic's internal defect-search benchmark, which ran on Claude Managed Agents and reports mean F1 and mean cost over ten runs. These four lines need fixing.

**"Dropping to `low` effort costs only a few points."**
That held for the Claude Fable models working alone. Claude Fable 5.1 went from 0.847 at `high` ($716 USD per run) through 0.839 at `medium` ($603 USD) to 0.829 at `low` ($527 USD). Claude Fable 5.2, run before its release, scored 4.3 points lower at `low` than at `high` for 37% less. It did not hold for Claude Opus 5.5, which fell to 0.489 at `low` ($38 USD).

**"`medium` and `high` are equivalent on Claude Opus 5.5."**
Alone, Claude Opus 5.5 scored 0.850 at `high` ($236 USD) and 0.827 at `medium` ($200 USD). The 2.3-point difference had a 95% interval of 0.7 to 3.9, and `medium` cost 15% less.

**"Claude Fable 5.1 at `high` found more than Claude Opus 5.5 at `high`."**
It scored 0.3 points lower, 0.847 against 0.850. The interval, 1.5 lower to 1.0 higher, shows no measurable difference, while the costs were $716 USD and $236 USD.

**"Run costs are token costs."**
The general rule was the list cost of each run's sessions, meaning tokens with prompt caching plus session runtime. For Claude Fable 5.2 working alone, runtime was under 0.2% of a run's cost and was omitted. Five Claude Opus 5.5 runs at `high` were priced only from token counts at 5-minute cache prices, because they ran partly with the 1-hour cache duration, whose cache writes cost more.